# Four activities and their tools: a walk through the Lovable MCP Server

Lovable's listing in the Claude marketplace says that the Lovable MCP Server "lets you create, iterate on, inspect, and deploy Lovable projects." A user adds the connector through the "Add to Claude" option. The walk below sorts tool names under those four activities, going by what each name says, for a user who is building one Lovable app.

**Creating.** The tool named for starting a project is `create_project`. Related names in the project group are `remix_project`, `list_template_projects` and `list_library_projects`. A user returning to earlier work has `list_projects` and `get_project`.

**Iterating.** The server has two messaging tools, `send_message` and `get_message`, one named for sending and one for retrieving. If the app involves a database, two further tools are relevant, `get_database_status` and `enable_database`, and they are the only listed tools with "database" in the name.

**Inspecting.** Four tools are named for looking at files and changes:

- `list_files`
- `read_file`
- `get_diff`
- `list_edits`

The first two concern files, while the last two concern a diff and edits.

**Deploying.** The last of the four activities has one tool of matching name, `deploy_project`.

This walk touches 15 tools: seven for projects, two for messages, two for the database and four for inspection. The server lists 24 tools in all.